If a program fails while it is waiting for a slow tool, the saved conversation shouldn't end with a tool call that has no `tool_result`. An async tools loop on the Claude Messages API avoids that through ordering. It keeps Claude's response aside during the wait, builds a result for each call, and then appends the response and the results to `messages` together. The waiting period that has to end first is called the hold on the `wait` call.